**Q: What am I supposed to hand over at the end of a `/claude-api build-eval` session? A quick `index.html` of my own seems easy enough.**

Skip the hand-rolled HTML index. The Claude API skill has two report builders in `shared/evals/report/`, named `build-report.mjs` (the full viewer) and `build-report-lite.mjs` (a single static page), and the report they build is the eval's deliverable. Both read the same flow directory, `.claude/hillclimb/<flow>/`, and both write the same `trajectory/scores.tsv`. Which one runs depends on what is on disk: the full builder if it exists beside the lite one in the extracted skill directory, and the lite one otherwise. People should be shown `report.html`, never the raw JSON.